**`thinking` blocks in Claude Haiku 5.5 responses**

`thinking` blocks can appear at the start of a response from Claude Haiku 5.5, because the model launched on October 7, 2026 with adaptive thinking on by default. Their text is omitted unless the request sets `thinking.display` to `"summarized"`. These blocks also need care when a conversation continues. If a later request sends them back after `system`, `tools` or earlier turns have been changed, Claude Haiku 5.5 can respond with a 400 error.